"Conversation management" names the task that keeps Anthropic's example car insurance chatbot, built with Claude, on its subject. It has two parts: staying on topic, which here means car insurance, and redirecting off-topic questions to relevant subjects. In the sample interaction, a question unrelated to insurance or cars leads Claude to clarify that it does not discuss unrelated topics, after which it steers the customer back to car insurance.